**Q:** Our Inference hooks circuit breaker tripped. Will saving any config change clear it, and how would I see that afterwards?

**A:** An ordinary save won't clear it, because a tripped breaker survives configuration updates. It clears when an update carries an explicit request to clear it, and it also clears whenever an update enables enforcement.

In the Claude Compliance API activity feed (`GET /v1/compliance/activities`), the `inference_hooks_config_updated` activity has an optional `reset_circuit_breaker` field (boolean or null). It records only whether that update carried the explicit request to clear the breaker. An update that enabled enforcement clears the breaker with or without that request, so `reset_circuit_breaker` alone doesn't identify every update that cleared it.